`pia-generation`, a skill in the `privacy-legal` plugin of Anthropic's `claude-for-legal` repository, drafts a Privacy Impact Assessment (PIA) in a team's house format. Among its stated limits, the first is approval: "It doesn't approve the processing. A human signs the PIA." The skill documents and assesses the data processing and routes the document for sign-off, but the approval itself comes from a person.